**My Managed Agents client marks a workflow run as finished when it sees `workflow_run.error`. That's the failure ending, right?**

No. In a Claude Managed Agents session (beta) that uses dynamic workflows, `workflow_run.error` is not the end of a run. A run counts as open from its `workflow_run.created` event until its `workflow_run.status_ended` event, so an error event should leave your bookkeeping untouched. Keep a set of run IDs and change it on those two events only. This Python example reads from `stream`, the session's open event stream:

```python
open_runs: set[str] = set()
for event in stream:
    match event.type:
        case "workflow_run.created":
            open_runs.add(event.workflow_run_id)
        case "workflow_run.status_ended":
            open_runs.discard(event.workflow_run_id)
```

Removing an ID on the error event could empty the set while that run is still open.